**Decision guide: which question to ask D&B Finance Analytics**

Finance and credit teams are the intended users of D&B Finance Analytics, according to its listing in the Claude marketplace. The listing says those teams can verify businesses, evaluate financial and predictive risk, speed up credit decisions, monitor portfolio health and take action, working through AI assistants, agents and enterprise applications. A D&B Finance Analytics license is needed. The choice of prompt in Claude depends first on scope: one company or the whole portfolio.

**When the question concerns one company**

- If a credit limit has to be evaluated, ask for the recommendation and its reasoning: "What is the recommended credit limit for [Company Name], and what factors contributed to that recommendation?"
- If the need is a broader picture of business risk, ask: "Summarize the financial risk, payment behavior, and predictive risk indicators for [Company Name]."

**When the question concerns the portfolio**

- To check portfolio health and find where trouble may lie, ask: "Which customers in my portfolio show elevated risk or signs of deterioration?"
- To decide the order of risk management work, ask: "Which customers should I review first based on recent alerts, exposure, and risk changes?"

The two portfolio prompts differ in what they request. The health question asks which customers show risk, and the prioritization question asks which come first, using three criteria: recent alerts, exposure and risk changes.